While drawing an architecture diagram for a new internal assistant, a solutions architect reaches the box where the model produces its answers. He needs to label three things: whose infrastructure it can run on, in what geography, and who operates it.

For Claude in Microsoft Foundry, Anthropic states all three. Inference, the step in which the model processes a request and generates a response, can run on Azure infrastructure in a US data zone, operated by Anthropic. So the infrastructure is Azure's, the data zone is in the US, and Anthropic is the operator. This option is new with the general availability of Claude in Microsoft Foundry. The architect should keep the wording accurate on his diagram: Anthropic says inference "can run" this way, which describes something that is available.